Yusuf holds an Admin API key with the `read:plugins` scope for his own division of a manufacturing group on Claude Enterprise. Curious about a plugin used by a sister division, he puts that division's ID into the request and receives a 404.

This is the expected result from Get Plugin Version (`GET /v1/organizations/plugins/{plugin_id}/versions/{version}`) in the Claude Plugins API. Reading a different organization through the `organization_id` query parameter is reserved for a `read:org_audit` or `read:compliance_org_data` key created for all of a parent organization's linked organizations. Any other key, including Yusuf's, may pass only its own organization's ID there, and another organization returns a 404. To see the sister division's plugin version, he needs a key of that parent-wide kind, and the division has to be a child of the key's parent.